The office manager of a small landscaping firm has two questions before she tells the crew leads about a new option. Does their subscription let them ask Claude aloud for documents and spreadsheets, and does that work use up their allowance?

Anthropic's changelog entry of December 11, 2026 answers both. Giving Claude tasks in voice mode, meaning spoken requests such as writing a document or updating a spreadsheet, is in beta on four plans: Pro, Max, Ultra and Team. If the firm is on the Team plan, it is on that list. As for the allowance, the entry states, "Tasks count toward your usage limits." A crew lead who asks by voice for an updated job spreadsheet is therefore drawing on those limits. Her note to the crew should mention both the beta status and the effect on usage.